# Preflight Checklist: A Key for Claude Compliance API Directory Calls

Before the first request, confirm each item below. The directory endpoints of the Claude Compliance API describe a Claude Enterprise organization: its linked organizations, their users, the roles defined on each, and its groups with their members. Groups are either role-based access control (RBAC) groups or groups provisioned through SCIM (System for Cross-domain Identity Management).

1. **The key has the right prefix.** A Compliance Access Key begins with `sk-ant-api01-`, and no other key type is accepted. An Admin API key, which begins with `sk-ant-admin01-`, receives 403 Forbidden.
2. **The key was created in the right place.** Create it in claude.ai. If the parent organization is enrolled in Centralized Management, admin.claude.com is the other place to create one.
3. **The key covers the parent organization.** Such a key returns data from every linked organization beneath the parent, so one credential reaches the whole tree.
4. **The scopes match the planned calls.** Use this table:

| Endpoints | Scope |
| --- | --- |
| User, user-preference, and group-member endpoints | `read:compliance_user_data` |
| The other directory and settings endpoints | `read:compliance_org_data` |

5. **Both scopes are present for full enumeration.** A job that lists organizations and then calls `GET /v1/compliance/organizations/{org_uuid}/users` crosses from one row of the table to the other. With only `read:compliance_org_data`, the first call succeeds and the users call returns 403 Forbidden.

A key that passes all five checks supports the usual purposes of these endpoints: seeding user lists for eDiscovery (electronic discovery), feeding reporting dashboards, and reconciling group membership against an external system of record.